**Q: Zoom Video SDK for Web: quickest path to camera, mute, screen share, chat and recording?**

Start from `client`, the `VideoClient` instance, and fetch the object that owns each task. Camera, audio, video attachment and screen sharing all go through the media stream from `client.getMediaStream()`. Chat and recording each have their own client. The Zoom plugin's navigation guide for the SDK lists these paths:

```js
const stream = client.getMediaStream();
stream.startVideo();                  // start your camera
stream.muteAudio();                   // mute audio
stream.attachVideo(userId, quality);  // attach video
stream.startShareScreen(canvas);      // start screen share

const chatClient = client.getChatClient();
chatClient.send(message);             // send chat message

const recordingClient = client.getRecordingClient();
recordingClient.startCloudRecording(); // start recording
```

In each case the first call navigates to the object and the second performs the action.